**Q: Our account opening takes a few days, but surely customers only judge us against other banks?**

Anthropic's financial services guide to building autonomous AI agents says otherwise. Its view is that customers measure a financial institution against every other digital experience in their lives. The contrast it draws is between splitting a dinner bill instantly on a phone and waiting days for a new account to open, and it says customers who notice the difference aren't being unreasonable. According to the guide, each point of friction nudges them toward competitors who have made finance feel effortless. It also notes that acquiring customers is very expensive, which is why losing loyal ones over clunky processes "hits twice as hard."